A plugin from an organization's Git marketplace may turn out to have a placeholder where a real file was expected. For third-party (3P) deployments of Claude Desktop, this became the behavior on all computers with v20.24353.0 on 2027-01-05. Any pinned commit must be updated after the needed file has been committed in the ordinary way, because the placeholders stand in for files kept in Git LFS.